A PDF-handling Agent Skill on Claude Platform can show a basic task inline and move the advanced material elsewhere. Under a "Quick start" heading, it presents this Python text-extraction snippet:

```python
import pdfplumber

with pdfplumber.open("document.pdf") as pdf:
    text = pdf.pages[0].extract_text()
```

One line then sends Claude to a bundled file for the rest:

```markdown
For advanced form filling, see [FORMS.md](FORMS.md).
```

Headings, embedded code and links can sit together this way because the instructions are ordinary Markdown, written as the body of the Skill's `SKILL.md` file.